**Can `forward-proxy-ca.crt` contain two certificates?**

*And if so, may I just leave the old one in there? This is for the Claude Enterprise MCP tunnel stack images that we build for our forward proxy.*

It holds two CAs at one time only: while the forward proxy's CA is changing. The old certificate comes out afterward.

Before the change, put both the old and the new certificate in `forward-proxy-ca.crt`, build the images, pin their digests, and apply the change to your install. Once the forward proxy's CA has changed, leave only the new certificate in the file, then build, pin, and apply again. Each round repeats only the five steps for adding the forward proxy's CA to the images.